**Pre-launch checklist: form extraction when another system controls the uploads (Python)**

Suppose a scanning service that your team can't change sends page images to the Claude API, and your job consumes the bounding boxes. Resizing before upload is out of reach, so the job rescales Claude's coordinates afterward. Confirm each item before processing at scale.

**The job recovers the size Claude actually processed.** This helper reproduces the resize calculation:

```python
import math


def resized_size(width, height, max_edge=1568, max_tokens=1568):
    def fits(w, h):
        return (
            math.ceil(w / 28) * 28 <= max_edge
            and math.ceil(h / 28) * 28 <= max_edge
            and math.ceil(w / 28) * math.ceil(h / 28) <= max_tokens
        )

    if fits(width, height):
        return (width, height)
    if height > width:
        resized_h, resized_w = resized_size(height, width, max_edge, max_tokens)
        return (resized_w, resized_h)
    aspect_ratio = width / height
    lo, hi = 1, width
    while lo + 1 < hi:
        mid = (lo + hi) // 2
        if fits(mid, max(round(mid / aspect_ratio), 1)):
            lo = mid
        else:
            hi = mid
    return (lo, max(round(lo / aspect_ratio), 1))
```

Dividing a returned point by this size yields normalized coordinates, and multiplying those by the upload's size yields original pixels.

**Limits follow the model's resolution tier.** Standard-tier models use 1568 for both `max_edge` and `max_tokens`. High-resolution-tier models use `max_edge=2576` and `max_tokens=4784`. A mismatch raises no error; it produces the wrong resized size and moves every box.

**Points are clamped before they are scaled.** Bound each coordinate by the resized dimensions so that a slight overshoot stays inside the original:

```python
w, h = resized_size(1075, 1520)  # (924, 1307)
x, y = min(max(462, 0), w), min(max(653.5, 0), h)
print((x / w * 1075, y / h * 1520))  # (537.5, 760.0)
```

**A known case passes.** The lines above serve as a test: on the standard tier, a 1075x1520 A4 page becomes 924x1307, and a table corner returned at (462, 653.5) belongs at (537.5, 760.0) on the original. With high-resolution limits passed by mistake, the helper would report no resize and the corner would stay at (462, 653.5).